**I assumed a Claude Managed Agents definition for `ant apply` was one big YAML file with the prompt and sandbox settings inside. Is that right?**

No, the definition takes two files, and the agent file is Markdown. In `agents/<name>.md`, the YAML frontmatter holds `name`, `model`, `tools`, `mcp_servers` and `skills`, and the Markdown body below it is the system prompt:

```markdown
---
name: ...
model: ...
tools: ...
mcp_servers: ...
skills: ...
---
You triage incoming bug reports and summarize them.
```

The sandbox isn't part of that file. An environment is defined separately in `environments/<name>.yaml`, and it can be reused across agents. The `ant apply` command syncs both files when you name them.